**I have several hundred questions about one long product manual and want to batch them to Claude as cheaply as possible. What should I submit first?**

Submit a batch with exactly one request in it. Your requests share a prefix, the manual, so prompt caching can reuse it. The most cost-effective way to use the 1-hour cache with the Message Batches API begins with gathering the requests that have the shared prefix, then sending a single one that contains the prefix and a 1-hour cache block. That lone request writes the manual to the 1-hour cache.

The remaining questions go in as soon as that job is complete, and you have to monitor it to know when. Cache hits in batches are still best-effort, since requests can be processed concurrently and in any order.